A reader who wants the key trends at a glance finds them first in a market report from Anthropic's research-agent demo, because the Executive Summary opens the document. Detailed Trend Analysis follows it, Implications and Recommendations comes third, and Sources and Methodology is the fourth and last section. This four-section structure is the output format requested by the `/market-trends` slash command in the claude-agent-sdk-demos repository.